Enterpret's listing in the Claude marketplace names five uses for its customer feedback data in Claude. Users can find top complaints and feature requests, uncover churn reasons and NPS drivers, track sentiment trends, measure feedback after a product launch, and pull customer evidence for PRDs and roadmap prioritization.